The Common Room roi-attribution skill discovers real stage values before proposing a definition. It filters to the opportunity type the user means, since most workspaces are mostly renewals. It reads stages from a list with `limit` 50, created in the last 6 months, then repeats the first filter below until nothing returns, and does so once more for an older window. Candidates are confirmed with the second filter, properties `["recordCount"]` and `limit` 1, reading `total`.

```
stringListFilter none [stages seen so far]
stringListFilter any [value]
```